**If I make a mistake in one server under `managedMcpServers`, do all my users lose every server I pushed? I'm nervous about rolling this out to Claude Code on a Friday.**

One bad entry doesn't take the others down. `managedMcpServers` is the managed setting that provides remote MCP servers to every Claude Code user on v2.1.259 or later, and each entry is validated separately. An entry loads only if it passes every check, such as having an `https://` URL and a `type` of `http` or `sse`. When an entry fails, Claude Code drops it, records a notice, and loads the rest.

To see the notice, run `/status`. If you deliver the setting through a Claude apps gateway, the gateway applies the same checks when it boots.